The Python SDK method `credentials.create`, reached through `client.beta.organization.claude_tag.bundles`, takes a Bundle ID as its first argument and returns the new credential. It belongs to the beta Claude Tag API, which only Claude Enterprise organizations can use. This call adds an `oauth2_jwt_bearer` credential, reading the RSA private key from `private-key.pem`:

```python
from pathlib import Path

import anthropic

client = anthropic.Anthropic()

credential = client.beta.organization.claude_tag.bundles.credentials.create(
    "capp_011CZkZjLP1cWxj5EtMmdgbq",
    display_name="Customer records",
    allowed_hosts=["crm.example.com"],
    auth={
        "type": "oauth2_jwt_bearer",
        "private_key": Path("private-key.pem").read_text(),
        "token_endpoint": "https://login.example.com/oauth2/token",
        "issuer": "crm-client",
        "audience": "https://login.example.com",
    },
)

print(credential.id)
```